**`eager_input_streaming` on or off: same fault, different delivery**

`eager_input_streaming` determines where a broken tool parameter has to be dealt with, and has no part in producing it. Left off, the Claude API buffers each parameter, and a broken one is delivered by the server as a single string value. Turned on for a streamed request, the fragments go straight to the client, which takes over the handling: validating against the schema, checking `stop_reason`, and guarding parse errors.